A developer is documenting the add-ons that her team uses with Claude, and her template asks for the exact tool names in each one. She has reached Lacuna Research, the Claude marketplace connector for searching machine learning and AI literature.

The connector has 13 tools, which she groups by the word in each name:

- Search: `search_lacuna`
- Single items: `get_paper`, `get_resource`, `get_hypothesis`
- Directions: `get_direction`, `get_direction_papers`
- Authors: `get_author_context`, `get_author_directions`, `get_author_neighbors`, `get_author_papers`
- Institutions: `get_institution_authors`, `get_institution_context`
- Venues: `get_venue_context`

Twelve of the names begin with `get_`, and only `search_lacuna` does not. The author group is the largest, with four tools. She records one more detail from the listing, which states that all of the tools are read-only and accessible without an account.